**Imported claude.ai memory and existing notes**

Memory import is the part of a claude.ai import that brings memory notes into Claude Desktop on third-party (3P), available in version 20.10192.0 or later through the **Bring Claude’s memory too** checkbox. It doesn't replace the notes that the user already has in Claude Desktop. One condition overrides the user's choice: where the administrator has turned memory off, the import doesn't bring any memory.